Claude opens a web page for Amara, a QA tester, and the page itself submits data to a Google host. The submission fails with HTTP 403, reason beginning "request blocked: this credential has restrict_credential_minting set, so a POST with a form body is refused". The request comes from the page, not from a command Claude wrote.

In Claude Tag, the refusal comes from **Block requests that mint new credentials**, selected when the organization's Google Cloud identity was connected. When a web page that Claude opened sends the form-body `POST`, and Claude doesn't need the Google Cloud identity on the request's host, an admin can allow that host without a credential.

Amara's admin weighs a real risk first. On a shared host whose paths don't name the organization's own bucket or project, this lets Claude send data to other Google customers' projects, and path patterns can't prevent it.